A booking platform's remote tool server, which Emeka Tan runs over HTTP, sometimes gains or loses tools. He is used to toggling tools through the objects that registration returns and wonders whether that is still the way to tell clients once the server sits on the web.

For an MCP TypeScript SDK v2 server mounted with `createMcpHandler`, it isn't. That handler builds a separate server instance for every request, so the Node/TypeScript SDK v2 guide in Anthropic's mcp-builder skill (in the anthropics/skills repository) says to publish changes on the handler itself:

```typescript
const handler = createMcpHandler(createServer);

handler.notify.toolsChanged();     // the tool list changed
handler.notify.resourcesChanged(); // the resource list changed
```

The guide adds one condition: these notifications go out only when the server's capabilities actually change. Emeka calls `toolsChanged()` when a tool is really added or withdrawn, and at no other time.